Raising `budget_tokens` gives Claude room for more reasoning in extended thinking, the deprecated fixed-budget mode of the Messages API used with earlier models such as Claude Haiku 4.5. The gain comes with two costs. Returns diminish as the budget grows, and latency goes up. Very large values add a practical concern as well: once a budget passes 32,000 tokens, send the request through batch processing so that it avoids timeouts.